**I generated an Analytics API key on the same claude.ai settings page where compliance keys live. Same page, so same access, I figured. Can it call the Compliance API?**

No. The Analytics API key is created on the API settings page in claude.ai (**API** under **Organization settings**), as a Compliance Access Key is, but it serves the Claude Enterprise Analytics API and doesn't work with the Claude Compliance API.

A Claude API key is no substitute either. That key (`sk-ant-api03-...`) comes from the API keys page in the Claude Console and is for calling Claude models through the Claude API.

The two key types that do work are the Compliance Access Key (`sk-ant-api01-...`) and, for the Activity Feed and Safety Cases only, the Console Admin API key (`sk-ant-admin01-...`).